To keep warehouse shipment data parseable, a logistics developer ends each request to Claude Haiku 4.5 with an `assistant` message holding a lone `{`. This sprint she adds a schema as a second safeguard, and the Claude API begins answering with 400 errors.

The two techniques are mutually exclusive. The trailing `assistant` message is a prefill, which Claude 4.5 and earlier models accept unless the model is retired on that platform. The schema goes in `output_config.format`, the setting for structured outputs. On these models, a request that carries both gets a 400 error, and its `message` states the cause.

Since her goal is JSON that matches a schema, she keeps `output_config.format`, deletes the `{` message and ends `messages` with a `user` message. Structured outputs make the response follow the schema, so the opening brace has no job left to do.